PHP and Ruby projects keep their package name when migrating from Amazon Bedrock to Claude Platform on AWS: `anthropic-ai/sdk` and `anthropic` respectively. Other languages switch to an AWS-specific one for the beta client. Rust uses `anthropic --features aws`, Java uses `com.anthropic:anthropic-java-aws`, Go imports `github.com/anthropics/anthropic-sdk-go/v2/aws`, C# uses `Anthropic.Aws`, and TypeScript installs `@anthropic-ai/aws-sdk`.